**Writing a runbook to decommission customer-owned storage**

Put the task that revokes Anthropic's access at the very bottom of any runbook for decommissioning an Amazon S3 bucket used with Claude's Enterprise Frontier Safeguards (EFS), a beta feature. Three Admin API stages precede it. Every workspace is first detached from the bucket. The bucket is then left in place during its drain. After that, you delete the External Storage, the record Anthropic holds for the bucket. Only with those done, in that sequence, do you take away the access.